Never missing a session event in Claude Managed Agents (beta) takes two reads and one filter. The live SSE (Server-Sent Events) stream is opened first so that it captures everything from that instant on. A history fetch comes second and supplies what was emitted earlier, including during a dropped connection. The client then hands out history events ahead of stream events and uses `event.id` to discard duplicates. Applied at each connect and reconnect, this routine is called the consolidation pattern.